The Python, TypeScript, and Go Anthropic SDKs each have a session tool runner, a component that runs tools for a Managed Agents session. With OpenTelemetry SDK tracing set up, these three SDKs trace each tool that the runner runs, in addition to the requests that your code sends. Managed Agents tracing by the SDK is available on the Claude API, Claude Platform on AWS, and Claude Models on Google Cloud (Anthropic managed), with all models.